**Is there a default rule for when special-case upgrade steps happen?**

*I'm drafting a timeline for upgrading self-hosted Claude Managed Agents. We have a few unusual pieces in our database and network setup, and I can't tell what goes before the cutover.*

Yes, and it has two parts. Do the extra work while the old release is still running, and put setting changes only in the new release's files. That default covers the special cases for particular Kubernetes, Docker Compose, database, sign-in and network setups. It yields whenever a specific case gives different instructions, so read each case that applies to you. For instance, switching from PgBouncer in transaction mode to a direct database connection means changing both releases' files.